**How to port a Go service and a Java service to the Google-managed Claude offering**

This procedure takes services from Claude Models on Google Cloud (Anthropic managed) to Claude Models on Google Cloud (Google managed), which runs on Google Cloud's Agent Platform.

1. **Verify access.** The project must be able to use Agent Platform, and the identity making calls needs a role that includes `aiplatform.endpoints.predict`. If either service calls Claude Opus 5.6, expect a 403 error mentioning `requires data sharing` until data sharing is on, unless the project is approved for zero data retention with that model. Data sharing gives Anthropic access to prompts to the model and its responses.

2. **Add the packages.** For Go:

   ```bash
   go get github.com/anthropics/anthropic-sdk-go/v2
   go get github.com/anthropics/anthropic-sdk-go/v2/vertex
   ```

   For Java with Gradle:

   ```kotlin
   implementation("com.anthropic:anthropic-java:3.27.0")
   implementation("com.anthropic:anthropic-java-vertex:3.27.0")
   ```

3. **Change how the client is built.** Go code uses `vertex.WithGoogleAuth()` where it had `googlecloud.NewClient()`. Java code uses `VertexBackend` where it had `GoogleCloudBackend`. Other languages follow the same pattern. C# moves from `AnthropicGoogleCloudClient` to `AnthropicVertexClient`, PHP from `Anthropic\GoogleCloud\Client` to `Anthropic\Vertex\Client`, Ruby from `Anthropic::GoogleCloudClient` to `Anthropic::VertexClient`, Rust from `google_cloud::Client` to `vertex::Client`, and Python from `AnthropicGoogleCloud` to `AnthropicVertex`. Any cURL scripts need their URL, headers, and body rewritten.

4. **Audit models and features.** Update the IDs of models earlier than Claude 4.6 by replacing the hyphen before the snapshot date with `@`, and confirm that neither service uses a feature the Google-managed offering doesn't support.

5. **Test in two stages.** Run a basic request to check the setup, then run each service's real code.

6. **Study rate limits.** Google Cloud manages them, and they should be reviewed before production traffic moves.